`ANTHROPIC_API_KEY`, `ANTHROPIC_AUTH_TOKEN` and an `ant auth login` profile are the three environment credentials that the Anthropic Python SDK can resolve by itself. Any one of them lets a Claude API client be constructed with an empty argument list:

```python
import anthropic

client = anthropic.Anthropic()
```

This default form is the preferred one for local development. An API key should not be hardcoded into the program.